**Finding which setup template a bucket matched**

At activation, a bucket registered as External Storage (a beta feature of the Claude API) may be found to use the IAM role names from a particular version of Anthropic's setup template, and that version can be recorded. Storage still awaiting activation has no recorded version, nor does storage outside S3, such as a Google Cloud Storage bucket, so both show null. The version, or null, is returned in `setup_template_version`.